Single sign-on (SSO) is a precondition for member provisioning in Claude Enterprise. Each organization, meaning each boundary around members, groups, settings, and data, needs its SSO configuration in place before provisioning is turned on. That holds for both paths: just-in-time (JIT) provisioning, which creates a member at first sign-in, and directory sync (SCIM), which pushes members and group memberships ahead of time.